Knowing what good looks like is, in the view of Jack Hayford, the most important part of building long-running agents. For cyber investigations, his team's standard covered which evidence matters, how it should be organized, and how an actionable conclusion differs from a guess. The engineers set it by doing real investigations by themselves and by drawing on the expertise of customers and design partners, all before any agent was built. Hayford is engineering lead for Outtake's agent platform, and the agent that followed was the Recon Agent, profiled by Anthropic on July 22, 2026.